**What options can go on the browser toolset entry in `tools`?**

Apart from `type`, the `browser_toolset_20260801` entry in a Messages API request takes three fields: `configs`, `cache_control`, and `allowed_callers`.

Per-tool settings live in `configs`. It is an object whose keys are member names, meaning the names of the individual tools inside the browser use toolset, such as `navigate` or `read_console`. The value under each key accepts two fields, `enabled` and `defer_loading`. The first decides whether Claude is offered that member, and the second whether the toolset's definition is deferred for tool search.

```json
{
  "type": "browser_toolset_20260801",
  "configs": {
    "read_console": { "enabled": true }
  }
}
```